`sk-ant-admin01-...` identifies a Console Admin API key, which comes from the Admin keys page of the Claude Console. It works with the Admin API. Its reach into the Compliance API is narrower than a full set of endpoints: it works with the Activity Feed and with Safety Cases. Safety Cases use carries a timing condition, which is that the key has to be created while the Safety Cases API is available.